**Network rules on requests in Anthropic Sandbox Runtime (srt)**

Rules on requests are srt's network lists `allowRead`, `allowWrite`, `askRead`, `askWrite`, `denyRead` and `denyWrite`, named and written like the filesystem lists. A read is a `GET` or `HEAD` request with no body, and any other request is a write. Since a write also gets an answer back, `allowWrite` covers reads, while `askRead` and `denyRead` cover writes.